The import job written by a data analyst at a retail chain fails on its first line of parsing. He assumed that asking for the roles in the company's Claude Enterprise organization would give him a bare list, and he tried to loop over the response directly.

List RBAC Roles in the Claude API (`GET /v1/organizations/rbac_roles`, available only to Claude Enterprise organizations) wraps the list in an object with three top-level fields. `data` is the array of RBACRole objects, one per role. `has_more` is a boolean that tells whether results exist beyond this page. `next_page` is a string or null, the cursor for the next page. With the role objects omitted, the outer shape is:

```json
{
  "data": [],
  "has_more": true,
  "next_page": "eyJjdXJzb3IiOiAicmJhY19yb2xlXzAxIn0"
}
```

The fix is to iterate over `data`.